**Opening links from an MCP connector without a prompt**

When an MCP server calls `ui/open-link` in Claude, web links that the author hasn't declared ask the user for confirmation. To skip that step for known destinations, the author lists them in the submission to Anthropic's connector directory. HTTPS origins on that list open directly, and so do listed custom URI schemes, with Claude Desktop excluded from the custom-scheme case. This recommended part of the submission is called allowed link URIs.